Marcus is estimating a project for a real estate listings company. Agents want to query listings from their phones between showings, office staff work in a browser or a desktop app, and the engineers live in a terminal. His draft plan has a separate integration for each group.

One remote MCP server covers them all. An MCP (Model Context Protocol) server gives Claude access to a product or its data, and a remote one runs on infrastructure the developer hosts. Claude connects to it from claude.ai, Claude Desktop, Claude mobile, Cowork, and Claude Code, and the same connector infrastructure backs every one of these apps.

Marcus can collapse his plan into a single server. Some details still vary by app: the OAuth redirect for Claude Code differs from the one for the hosted surfaces, and so do the size and timeout limits.